Python-only projects often lack both `node` and `bun`, which are the runtimes for the claude-api skill's `runner-scaffold.mjs`. Such a project can still evaluate its Claude app without adding either one. The developer writes the runner in Python, or whatever language the project uses, and makes it produce `baseline` and `v<N>` directories, rows in `results.jsonl`, `errors.jsonl`, and one `traces/<id>_rep<k>.json` per case and rep. The field reference for these outputs ships in the skill at `shared/evals/report/SCHEMA.md`.